**Out of 1,000 tickets last week, Claude's classification sent 910 to the correct team straight away. How do I turn that into a score, and is it good enough?**

That's 91 percent routing accuracy. The metric is typically the number of correctly routed tickets as a percentage of total tickets, where correct means assigned to the appropriate team or individual on the first try. Here, 910 divided by 1,000 gives 91 percent. Industry benchmarks often aim for 90–95 percent, so you are inside the range, near its lower end. The benchmark can vary with the complexity of the support structure, so settle the exact threshold for your Claude ticket router together with your support team.